**Q: Does PR Review Toolkit have anything that reviews how my types are designed?**

It does. Type Design Analyzer is the agent in the PR Review Toolkit plugin that handles type design, and it evaluates two things. One is type invariants, meaning the conditions that should always hold for values of a type. The other is encapsulation quality, meaning how well a type keeps its internal details contained. The plugin is listed in the Claude plugin marketplace on claude.com, and Type Design Analyzer is one of its six specialized agents for pull request reviews.